Fast mode for Claude Opus 4.6 was deprecated, according to Anthropic's changelog entry of May 28, 2026. Anthropic told users that they would need to move those fast mode requests to one of two models, Claude Opus 4.8 or Claude Opus 4.7. The notice appeared in the same entry that introduced fast mode support for Opus 4.8, where fast mode runs the model at 2.5 times its normal speed and was at that time a research preview.